**When the reviewer's structured reply never arrives**

The Claude Cookbook's scheduled reviewer, the Python Claude Agent SDK script `scheduled_review.py`, answers with a reply validated against a schema. A run can end without one if validation keeps failing, or if a model fallback withdraws a finished reply after the retries are used up. The saved session is not at fault in either case, and for that reason the session file stays where it is. The run exits 1, merits an alert, and its `REVIEW-RUN-INCOMPLETE` line identifies the cause as `subtype=error_max_structured_output_retries`.